**Memo: what changes when Claude Code records move from OpenTelemetry to the Compliance API**

Our Claude Enterprise organization currently streams Claude Code and Cowork activity to an OTLP collector. Anthropic recommends the Compliance API for retrieving session content, so this memo lists the differences.

**Operations.** OpenTelemetry logging pushes data to us: an admin set the OTLP endpoint and content-capture settings, and we run the collector and storage. The Compliance API's session endpoints, both local (users' machines) and remote (cloud), reverse the direction. We query and export over HTTPS from Anthropic-hosted infrastructure, and our existing Compliance Access Key works.

**Retention.** Today our own policies decide. With the API, Anthropic holds the data. Local sessions last 6 years unless the organization sets a finite custom conversation retention period, which then applies; with HIPAA readiness enabled, the period is 30 days. No default period exists for remote sessions.

**What we gain.** Both routes deliver user prompts and assistant responses, though OpenTelemetry does so subject to content-capture settings. Tool detail differs:

| | Compliance API transcripts | OpenTelemetry logging |
| --- | --- | --- |
| Tool inputs | Up to 10,000 bytes each by default; about 1 MiB on request | Truncated summaries |
| Tool results | Each text entry cut at the same limits | Metadata such as size and success |

Claude Code can also capture result content over OpenTelemetry with an optional, size-capped setting.

**What we would lose by switching the collector off.** The session endpoints return no host or device metadata (terminal type, workspace paths) and no token usage or cost, all of which OpenTelemetry provides. The Claude Enterprise Analytics API can supply usage and cost.

**Recommendation.** Pull transcripts from the Compliance API, and keep the collector if device metadata is still wanted.